Pricing a subscription for a genealogy report writer means knowing what each month costs, and its founder expects 10 million input tokens and 2 million output tokens on Claude Opus 5.5. The rates, per million tokens, are:

| Item | Price |
| :---- | :---- |
| Input | $4 |
| Output | $20 |
| 5-minute cache write | $5 |
| 1-hour cache write | $8 |
| Cache read | $0.20 |

At base prices the month comes to $40 for input plus $40 for output, or $80. Reports that need no immediate reply can go through the Batch API, which discounts both input and output by 50% and brings the same volume to $40.

The cache rows concern prompt caching, which reuses repeated prompt content. The $0.20 read price is the figure for Claude Opus 5.5; cache read rates differ across Claude models.